A smart-speaker companion app should play a soft chime once Claude has finished a streamed answer. Its C# developer types `streamEvent.TryPickMessageStop`, reasoning that the whole message is what stops, and the compiler reports no such member.

The Claude API C# SDK names these methods more briefly. On `RawMessageStreamEvent`, the type of each item read from `client.Messages.CreateStreaming(parameters)`, the TryPick methods test which kind of event has arrived, and their names drop the `Message`/`Raw` prefix. There is no `TryPickMessageStop`; the method for the chime is `TryPickStop`.

The same shortening gives `TryPickStart` and `TryPickDelta`. The remaining three methods keep `ContentBlock` in their names: `TryPickContentBlockStart`, `TryPickContentBlockDelta` and `TryPickContentBlockStop`. `TryPickStop` and `TryPickContentBlockStop` are therefore two distinct methods, and the replacement for the mistyped name is the shorter one.